**We call the Claude API over raw HTTP, no SDK. How long should we wait between retries? I'd like to copy whatever the official clients do.**

The Claude API SDKs use a two-step rule. If the failed response includes a `retry-after` header, they wait as long as that header says. If it doesn't, they fall back to exponential backoff, meaning a growing delay between attempts, ranging from 0.5 to 8 seconds.

In your own HTTP code, cover the same ground. Follow the `x-should-retry` header (`true` or `false`), which tells you whether to try again at all. Follow `retry-after` for the delay. Use backoff when no delay is given, and set a retry limit so that a request that keeps failing eventually stops.